Two steps, creating a Claude Managed Agents session and sending its opening instruction, can be collapsed into a single Python SDK call. The call names an existing agent and an existing environment by ID, then wraps the instruction in a `user.message` event containing a `text` block:

```python
first_message = {
    "type": "user.message",
    "content": [{"type": "text", "text": "Review the auth module."}],
}

session = client.beta.sessions.create(
    agent=AGENT_ID,
    environment_id=ENVIRONMENT_ID,
    initial_events=[first_message],
)
```

The parameter that carries the event is `initial_events`, and because the list is non-empty the agent loop starts in this call.